**No virtual background, no tab audio, restricted screen sharing: the Safari case**

If a desktop user of an embedded Zoom web meeting can't set a virtual background or share a tab's audio, and can send a screen share only on macOS Sonoma with browser version 17 or later, the pattern matches Safari. The Zoom plugin for Claude documents these three gaps for the Zoom Meeting SDK for Web in its browser-support reference. Its recommendations add that the Sonoma and Safari 17+ condition belongs to Client View, one of the SDK's two views; the other, Component View, works with earlier Safari releases.